**Q: I'm new to this. I just cloned Anthropic's claude-cookbooks repo and would like to try the knowledge graph extraction evaluation. What do I type, and from which folder?**

Work from the repository root. First install the dependencies and create the environment file that will hold your API key:

```bash
uv sync --all-extras
cp .env.example .env  # then edit .env to add ANTHROPIC_API_KEY
```

The first command installs the dependencies. The second copies the example file to `.env`, which you then edit to add `ANTHROPIC_API_KEY`. With that done, run the scoring script, still from the root:

```bash
uv run python capabilities/knowledge_graph/evaluation/eval_extraction.py
```

The script scores entity and relation extraction against the hand-labeled gold set that ships with the knowledge graph guide.